**Since Claude Code is a terminal tool, login happens entirely in the terminal, right? We only opened the gateway address.**

No, the browser is involved. When the standalone Claude Code command-line tool signs in through Claude for Government, sign-in finishes in the user's browser, and the browser needs to reach three things:

- The Claude for Government host.
- That host's sign-in service.
- Your agency's identity provider.

These are the same browser destinations that Claude Desktop sign-in needs, so an agency that already allows them for Claude Desktop has this part covered. The gateway address you opened, over HTTPS on port 443, is still required: the tool itself uses it for sign-in, organization settings, and model inference.